Expected answers are shown on an extra hillclimb results page only when the app under test cannot read the flow directory, the directory where the page is stored. If the app can read it, they are left off entirely. Otherwise, what a case expects appears beside its grade, within the held-out rule that limits what the page may show about test-split cases. The page is static HTML built beyond `report.html` for an eval hillclimb, the round-by-round improvement of a Claude app.